`--init-only` is a Claude Code CLI flag that runs hooks and then quits. Hooks are user-defined handlers that execute at set points in the Claude Code lifecycle. With this flag, Claude Code executes `Setup` hooks along with those `SessionStart` hooks that have the `startup` matcher. It then exits, and no conversation is started.

```bash
claude --init-only
```